When a Claude for Government Desktop Org Admin or a Tenant Admin wants to reach Anthropic Support, the place to look is the bottom of the Claude for Government admin portal. There the admin clicks "Support" to begin. Holding one of those two roles is a requirement, because the prioritized route that starts with this click is unavailable to users in other roles.